**Using View details and Copy details on `Ask your admin to set up Claude on <host>`**

**View details** and **Copy details** on Claude Desktop's `Ask your admin to set up Claude on <host>` card produce the text that lists the versions an SSH host is missing. The card appears on devices with `sshHostProgramsPreinstalled` on. The user selects **View details**, then **Copy details**, and sends the text to the administrator. For Claude Code the text can give a range, in which case any version inside the range works. When no versions are named, `ssh.log` in the device's logs directory names each missing file.